**I'm new to this and want to use Zoom RTMS with meetings and webinars through an OAuth app. Which keys go in my `.env`, and where do I copy them from?**

You need two keys: `ZOOM_CLIENT_ID` and `ZOOM_CLIENT_SECRET`. The RTMS environment-variable reference in the partner-built Zoom plugin for Claude (repository anthropics/knowledge-work-plugins) marks both as required in OAuth mode. Their purpose is RTMS subscription and authentication in Meetings/Webinars mode. To get the values, open Zoom Marketplace and look at the OAuth app credentials, where both the client ID and the client secret are found.